`tasks/delete` is the JSON-RPC method that Model Context Protocol (MCP) proposal SEP-1686 (Tasks, created 2025-10-20) defines for explicitly removing a task along with its associated results. A task is a durable state machine wrapping a request. The requestor, which is the client or server that sent that request, passes the task ID:

```json
{
  "jsonrpc": "2.0",
  "id": 6,
  "method": "tasks/delete",
  "params": {
    "taskId": "786512e2-9e0d-44bd-8f29-789f320fe840",
    "_meta": {
      "modelcontextprotocol.io/related-task": {
        "taskId": "786512e2-9e0d-44bd-8f29-789f320fe840"
      }
    }
  }
}
```

The response's `result` holds nothing but `_meta`, carrying the same `modelcontextprotocol.io/related-task` ID. SEP-1686 is a historical record of the experimental tasks feature in the `2025-11-25` specification, and the current specification is authoritative.